**Thinking blocks are part of the cleanup**

Thinking blocks, the reasoning that Claude returned on earlier turns, have to go when you scrub a conversation history for a model with preserved thinking, such as Claude Sonnet 5.5. Find the first place where the secret, personal data, or injected text appears. Remove the content itself, then remove every thinking block that comes after that point. The cost is that Claude continues the conversation without the reasoning those blocks held.